**`user.tool_result` and `user.custom_tool_result` at the budget cap**

`user.tool_result` and `user.custom_tool_result` are settle events in Claude Managed Agents (beta): they close out work already in progress instead of starting new work. When a session has reached its budget, the hard spend ceiling set at session creation, it still accepts them. The platform records the result but does not issue a new model request in response, so the session stays paused at its budget. The paused work continues once the budget is changed or removed through a session update.